**Q: If I ask the claude-for-legal law-student plugin for a ten-question session, I get feedback after each question instead of waiting until the end, right?**

Right. The `session` skill tells Claude to run the questions one at a time instead of presenting all ten together. After each question, Claude is to explain why the answer is right or wrong. The skill also instructs Claude to flag the body of rules involved when jurisdictions diverge, so the student is told at that point that the rule is not the same everywhere. In a run of `/law-student:session Evidence 10`, that means ten rounds of question, answer and explanation.